**A two-block `system` prompt for Claude prompt caching (Python SDK)**

`system` in the Claude Messages API accepts a list of text blocks, and each block can have its own `cache_control` breakpoint. With rarely changing instructions first and RAG documents (retrieved knowledge base text) second, the documents form an independent cache segment. Updating them leaves the cached instructions and cached tool definitions valid. This list is passed as `system` to `client.messages.create`:

```python
system = [
    {
        "type": "text",
        "text": "You are a museum guide. Cite the exhibit notes...",
        "cache_control": {"type": "ephemeral"},
    },
    {
        "type": "text",
        "text": "Exhibit notes for this season...",
        "cache_control": {"type": "ephemeral"},
    },
]
```